**Requirements for capturing intent as intent.md**

Capturing intent as `intent.md`, the Markdown proto-spec that starts development in Anthropic's AI-native SDLC playbook, has no prerequisites. It does depend on three pieces of infrastructure:

- Claude access for people who are not engineers, through claude.ai or Cowork.
- An agreed `intent.md` template.
- A shared, version-controlled home for intent that the product owner watches.